**Two URL fields show up in the OAuth credential for a Claude Managed Agents vault. Aren't they the same address? I'd paste my MCP server's URL into both.**

They point to different things and sit at different depths. `mcp_server_url` is the MCP server itself and goes directly in `auth`. `token_endpoint` is the OAuth token endpoint and goes in the nested `refresh` hash. With Slack and the Ruby SDK's beta vault API, the two differ in host as well as path:

```ruby
client.beta.vaults.credentials.create(
  vault.id,
  display_name: "Alice's Slack",
  auth: {
    type: "mcp_oauth",
    mcp_server_url: "https://mcp.slack.com/mcp",
    access_token: "xoxp-...",
    expires_at: "2026-04-15T00:00:00Z",
    refresh: {
      token_endpoint: "https://slack.com/api/oauth.v2.access",
      client_id: "1234567890.0987654321",
      scope: "channels:read chat:write",
      refresh_token: "xoxe-1-...",
      token_endpoint_auth: {type: "client_secret_post", client_secret: "abc123..."}
    }
  }
)
```